**Claude Md Composer: purpose and structure**

Claude Md Composer is a plugin listed in the Claude marketplace on claude.com. It works on CLAUDE.md files, which its listing also calls memory files, and it performs three operations on them: auditing, composing, and refactoring.

The listing names the approach behind these operations as the 'recipe book, not filing cabinet' pattern. It attaches three goals to that pattern. Memory files should be scannable, they should be token-lean, and they should be organized.

Organization follows a structure that the listing calls the 4-level hierarchy. It gives the levels in this order:

1. enterprise
2. project
3. user
4. local

In the listing's own notation, the hierarchy reads enterprise → project → user → local.

The plugin includes one component, a skill named `claude-md-composer`. The skill's description repeats the three operations of the plugin as a whole and states their purpose in terms of size: "Audit, compose, and refactor CLAUDE.md files so they stay under the token budget." The two descriptions therefore overlap on token use. The plugin's summary asks for token-lean files alongside scannability and organization, while the skill's description frames the target as staying under the token budget.